The migration procedure from Claude Models on Google Cloud (Anthropic managed) to Claude Models on Google Cloud (Google managed) has five steps:

1. Set up access for your project and for the identity that makes the calls.
2. Install the SDK package that provides the Google managed client.
3. Replace the import and the code that creates the client.
4. Check your model IDs and the features that your code uses.
5. Send a test request, and then run your own code.

Google Cloud manages rate limits on the Google managed offering. Read about those limits before production traffic moves over.